Seven skills, three hooks and one component that runs on the user's computer make up a spec-anchored development plugin in the Claude marketplace. PreToolUse, PostToolUse and SessionStart are the hooks. The skills are named spec-init, spec-adopt, spec, spec-review, spec-settings, spec-doctor and spec-remove. The locally running component is called Specsheriff, and the plugin that bundles all of these is SpecSheriff.